With `deletion_protection` set to `true`, the Anthropic Terraform provider raises an error where it would otherwise destroy or replace a resource. `true` is also the default, and that default extends to resources you import and to those an earlier provider build created. Types carrying the argument include `anthropic_workspace`, `anthropic_service_account`, `anthropic_federation_rule`, and `anthropic_skill`. Each such resource's page on the Terraform Registry shows the argument.